**Detecting a workflow launch and capturing its script from Python**

If you want to know that Claude chose to orchestrate a task with a script, and to see that script as it is submitted, inspect the assistant's tool calls while streaming. Loop over `query()` from the Python Agent SDK (0.2.90 or later supports Claude Code dynamic workflows) and check each `AssistantMessage`. The call to look for is the `ToolUseBlock` named `"Workflow"`, and `block.input.get("script", "")` returns the generated JavaScript.

```python
async for msg in query(prompt=prompt, options=options):
    if isinstance(msg, AssistantMessage):
        for block in msg.content:
            if isinstance(block, ToolUseBlock):
                if block.name == "Workflow":
                    print(len(block.input.get("script", "").splitlines()), "lines")
```